**Q: My leadership updates list everything the team did, like meetings and closed tickets, and end with "support needed." What would Anthropic's stakeholder-update skill change?**

It would change both the opening and the ask. The skill, from Anthropic's Product Management plugin, advises leading an executive update with the conclusion rather than the journey. In its words, executives want "we shipped X and it moved Y metric" and not "we had 14 standups and resolved 23 tickets." Counts of activity give way to the outcome and its effect. The closing request also has to be specific. The skill contrasts "Decision on X by Friday" with "support needed," and favors the first, which names both the decision and the deadline.